**I thought the HR plugin in Claude Cowork only handled performance reviews. We're redrawing team structure next quarter. Is there anything in it for that?**

The Human Resources plugin for Claude Cowork covers more than reviews, and the skill you want is /org-planning. It handles headcount planning, org design and team structure optimization, so redrawing teams falls within its scope.

The review skill you had in mind is /performance-review, a different skill in the same plugin that structures a review with a self-assessment, a manager template and calibration prep. Choose /org-planning for questions about how many people you need and how teams are arranged, and /performance-review for the review process. If your admin manages plugins, the Human Resources plugin may not be available to you yet.